The page titled Preserved thinking, published by Anthropic, governs whether a given edit to conversation history is valid on the Claude API. It matters during cost work because pruning, meaning the removal of earlier history on the client so that fewer input tokens are sent, is such an edit. The client-side prune recipes in Anthropic's cost guide and cookbook do not account for preserved thinking, so neither can confirm that a prune is valid. A developer checks each planned trim against the Preserved thinking page first.